Claude Fable 5.2 in the advisor role has no executor restriction: whichever model acts as executor in the beta advisor tool accepts it. You can therefore leave the executor alone and set only the advisor's `model`:

```json
{"model": "claude-fable-5-2"}
```

One consequence needs checking first. Advice from a Claude Fable 5.2 advisor is returned encrypted, which matters to any code that reads the text of the advice.